`common.ts` is the file of shared Zod definitions that the Canopy build plan (`prompts/canopy/BUILD_PLAN.md` in Anthropic's archived `riv2025-long-horizon-coding-agent-demo` repository) tells the coding agent to write in `shared/src/schemas/`. Canopy is a JIRA-like project management app. The file declares five enums, each a fixed list of allowed strings, for issue types, priorities, sprint states, status categories and user roles:

```typescript
export const IssueType = z.enum(['Epic', 'Story', 'Bug', 'Task', 'Sub-task']);
export const Priority = z.enum(['Highest', 'High', 'Medium', 'Low', 'Lowest']);
export const SprintStatus = z.enum(['future', 'active', 'completed']);
export const StatusCategory = z.enum(['todo', 'in_progress', 'done']);
export const UserRole = z.enum(['admin', 'member', 'viewer']);
```